**Got a 404 reading a flagged message that came from a Managed Agents run. Any other way to get the session ID?**

Yes, use the Transcript file. On Claude Platform, some flagged messages from sessions on Anthropic's Claude Managed Agents service return a 404 error from the Safety Cases API (beta, part of the Compliance API). For those messages, get the session's ID from the Transcript file in the workspace's Case bucket.

When the read succeeds, the file isn't needed. The session's ID is then available in `details.content`, the part of the response with the stored request and response, and you read it there as you would from a Transcript file. An investigation script can try the API read first and turn to the Case bucket on a 404.